# How to set up the claude-quickstarts docker-memory demo and start a session

The docker-memory demo in Anthropic's claude-quickstarts repository runs managed-agent sessions in Docker containers on your machine, with a memory store attached.

**1. Check the prerequisites.** You need Docker, `jq`, and the `ant` CLI 2.0 or later (`brew install anthropics/tap/ant`). Authenticate with `ant auth login` once, or export `ANTHROPIC_API_KEY` in your shell. Python is not needed on the host, since the SDK is inside the container image.

**2. Create the resources, once.** From `managed-agents/self-hosted-sandboxes/docker-memory`, run:

```sh
ant apply .
cp .env.example .env
```

`ant apply` reads one file for each resource. The agent comes from `agents/memory-demo.md`, whose frontmatter is configuration and whose prose is the system prompt. The environment comes from `environments/self-hosted.yaml` and the store from `memory_stores/user-preferences.yaml`. After you approve the plan it displays, it creates all three and writes their IDs to `claude-lock.json`.

**3. Add the environment key.** Mint a key in the Console (Environments, then your environment, then Keys) and set `ANTHROPIC_ENVIRONMENT_KEY=` in `.env`.

**4. Start the sandbox side.** Run `./start.sh`, which builds the image and polls for sessions, and leave it running.

**5. Create a session.** Any other terminal or machine with the same `claude-lock.json` can do this:

```sh
agent=$(jq -r '.resources["./agents/memory-demo.md"].id' claude-lock.json)
environment=$(jq -r '.resources["./environments/self-hosted.yaml"].id' claude-lock.json)
store=$(jq -r '.resources["./memory_stores/user-preferences.yaml"].id' claude-lock.json)
ant beta:sessions create --agent "$agent" --environment-id "$environment" \
  --resource "{type: memory_store, memory_store_id: $store, access: read_write}" \
  --initial-event "{type: user.message, content: [{type: text, text: 'Remember that I indent with tabs, 3 wide.'}]}"
```

The lockfile is keyed by the file that declares each resource. The `--resource` flag attaches the store, and `--initial-event` supplies the first user message.